**After creating an agent in Python, how can I print its tool settings to check that my domain lists are there?**

Read them from the object that `client.beta.agents.create` returns. A Claude Managed Agents agent (beta header `managed-agents-2026-04-01`) exposes its tools as `agent.tools`. Find the one whose `type` is `"agent_toolset_20260401"`, then convert every item in `tool.configs` with `to_dict()` so it can be serialized as JSON:

```python
import json

for tool in agent.tools:
    if tool.type == "agent_toolset_20260401":
        print(json.dumps([config.to_dict() for config in tool.configs], indent=2))
```

Here `agent` is the return value of the create call. Look at the `web_search` and `web_fetch` entries in the output for settings such as `allowed_domains` and `blocked_domains`.